`cmek_operation_unsupported` means that the calling organization uses customer-managed encryption keys (CMEK). The Claude Tag API (beta, Claude Enterprise organizations only) returns it with status `400` for adding a repository or plugin to a Bundle, or for adding or updating a credential or domain entry. Braces in its two possible messages mark the part that varies:

```text
{field}: entries cannot be added through this API for an organization that uses customer-managed encryption keys
```

```text
this API stores no {credential or domain} for an organization that uses customer-managed encryption keys
```

The Anthropic account team can tell you what your organization can change.